Plugins, project tags, Claude Tag, spend limits and Claude Academy enrollments each have Claude Admin API endpoints that only Claude Enterprise (claude.ai) organizations can use. Claude Console (Claude Platform) organizations have no access to them. Project tags and Claude Tag are in beta. Claude Academy enrollments carry one further restriction: an Enterprise organization with HIPAA readiness enabled cannot use them.